Error handling written for Linked billing carries over only in part to an app that adds signing in with Claude, which is in beta. The errors about billing don't apply to sign-in, the other shared OAuth protocol errors do, and several cases have sign-in rules of their own. A failed refresh, for instance, can come from **Offline access** being off on the app's **Permissions** tab. The codes to review for sign-in behavior are `unauthorized_client`, `invalid_client`, `invalid_grant`, `invalid_scope` and `access_denied`.